The Claude Cookbook "Latency Optimization on the Claude API," published November 2, 2026, included a multivariate test of 32 agent settings. Two loop changes, prefetch (fetching the claim up front to save the agent's first lookup) and bigger pages for the agent's lookups, were each switched on or off and crossed with eight model settings: Haiku 5.5 at medium and high effort, Sonnet 5.5 at every effort, and Opus 5.5 with fast mode at every effort. Every setting ran all 154 tasks for three rounds. Of the 32, 25 met the 95% accuracy bar, yet none was fastest on every latency measure.